**Keeping declined alert proposals from coming back**

A team that has rejected an alert-rule change should not be offered that change again after the next incident. Anthropic's oncall-kit handles this with one lasting record: the report first written during the Mine phase of the `oncall-setup` skill is kept for good, and each post-incident proposal and decision is added to it. That record lives at the repo root under the name `alert-coverage.md`.